**The Notes field and ambiguity**

Notes is the field of the report spec where the report-builder skill, in Anthropic's Small Business plugin, records ambiguity instead of silently resolving it. When the business owner clarifies something, the skill tells Claude to write down what they said. Six months later, that note is the only record of why the number is calculated the way it is. One sample entry reads:

```
Notes:        Labor measured against revenue, not total costs (confirmed).
```